`created_at` on a Claude Compliance API local session is the timestamp of the session's first retained inference call, given in RFC 3339 format in UTC. Retention can shift it. If the session's activity spans the retention boundary of the child organization it belongs to, calls older than that boundary are no longer reflected. The value then marks the earliest call still retained, which is always strictly after the boundary and never the boundary itself.